Opening the run directory after a long attempt at a number-theory problem, a doctoral student finds only two files from the last wave of full proof attempts. He had expected more and suspects the run skipped something.

A small count is allowed. In `/math-proof:siege`, a skill of the math-proof Claude Code plugin, the SELECT BRIEF tells the judge (the sub-agent that directs the run) to choose at most `{MAX_COMMIT}` routes for this commit wave. That placeholder is a ceiling, and the brief adds: "fewer is fine — only routes with something concrete". Each chosen route becomes its own query file in the run directory DIR, numbered in order:

```
DIR/r3_q1.md
DIR/r3_q2.md
```

Two files can simply mean the judge found two routes concrete enough to be worth committing.